**Q: What status labels should go on latency patches for a Claude API app? We just use "done" and "not done".**

Use three tags, and put one on every diff:

- *measured*: the change was timed and also checked on your eval, the project's test of answer quality.
- *quality not checked*: the change was timed at most, so nothing yet shows that answers held up.
- *proposed*: the change is being suggested and doesn't yet have the evidence for *measured*.

"Done" hides whether anyone looked at quality, which is what a reviewer most needs to know. The tags only work if each latency change sits in its own diff. If prompt caching and lower effort share a patch, their effects can't be told apart, and one tag can't describe both accurately.